**Looking for the settings in the wrong place**

Two colleagues at an engineering consultancy share the job of setting up Claude. Marta wrote the settings on a surveyor's laptop. When the app showed the claude.ai sign-in page, Dan went to inspect the company-managed settings and could not make sense of what he found there.

Claude Desktop on third-party (3P) can be configured through a local config file or through a managed location, such as a profile or policy. When the app shows the standard claude.ai sign-in screen instead of the home screen, the configuration was not read. One common cause is a mix-up between those two places: the configuration was written to the local config file while the administrator is checking the managed location, or the reverse.

Dan should confirm with Marta which of the two she wrote to, then check that same location on the laptop.